Building critical thinking skills is helped by reasoning through a problem with guidance instead of receiving the finished answer. A learner who wants that experience can request it from Anthropic's assistant Claude by asking it to guide the reasoning process and hold back the answers. Beyond this option, Claude adjusts to how the individual learns and how quickly they want to move.